Label blocking in Claude Enterprise shows up differently depending on where a file or email with a blocked Microsoft Purview sensitivity label is opened. Through the Microsoft 365 connector, Claude tries to open the item and gets a notice instead of the content. In the Claude add-ins for Office apps, people see a message that Claude is unavailable for that document or email.